**Reading one tool request in a displayed response**

```json
{"user_id": "ENG001"}
```

This JSON is the input that `claude-sonnet-4-6` supplied when it asked for the mock tool `get_custom_budget` to check employee ENG001's travel budget. Next to it, the displayed Claude API response gives the name of the tool, the caller that invoked it, and an identifier that starts with `toolu_` and is different for every request. The display comes from the Claude Cookbook's Python tutorial on Programmatic Tool Calling (November 24, 2025). Each such group of name, ID, caller and input is a tool use block.